Teaching a law clinic student to read a generated draft critically rather than accept it is the aim of one onboarding exercise in Anthropic's legal-clinic plugin. The draft, which the plugin describes as competent but not final, comes from running `/draft eviction-answer` on a made-up client's intake. The student must then identify its strengths, its errors and the changes needed before the professor sees it. It is the second practice exercise in the ramp skill of the anthropics/claude-for-legal repository.